**Restricting file reads and writes in the TypeScript Agent SDK sandbox**

An application that needs to control which files can be read or written in sandbox mode supplies lists of file path patterns. The TypeScript Agent SDK accepts four such lists: `allowWrite`, `denyWrite`, `denyRead` and `allowRead`. Every one is an optional `string[]`, and one that is omitted is treated as `[]`. They sit under the `filesystem` key of the `sandbox` option, whose overall type is `SandboxSettings`. The type of that `filesystem` object is named `SandboxFilesystemConfig`.

```typescript
sandbox: {
  enabled: true,
  filesystem: {
    allowWrite: ["/tmp/build"],
    denyWrite: ["/home/dev/project/package.json"],
    denyRead: ["/home/dev/archive"],
    allowRead: ["/home/dev/archive/current"]
  }
}
```